**Q: I've used memory tools before, and the habits around them matter as much as the storage. What practices does the Kemory Plugin's memory skill teach?**

The skill is named `kemory`, and the Kemory Plugin's Claude marketplace listing describes it as covering how to use Kemory persistent memory well. It names four practices:

- **Recall before re-deriving:** check memory first, before working something out again.
- **Rate what you use:** give a rating to the memories that get used.
- **Store durable facts as they happen:** save lasting facts at the time they come up.
- **Write for retrieval:** word memories so that semantic search, which matches on meaning, can find them again.